# Quantities, units and money in the claude-for-manufacturing consolidated dataset

The claude-for-manufacturing plugin in anthropics/claude-plugins-official includes a skill, `data-consolidate`, that joins plant records into one working file with a tab per entity. Version 6 of the consolidated dataset contract fixes the shape of that file, and its quantity columns follow rule 5: differing units of measure (UOMs) are flagged and never silently summed.

## A number travels with its unit

| Column | Type | Requirement |
|---|---|---|
| `qty` | number | Required where a quantity is reported |
| `qty_verbatim` | number or null | The quantity as originally signed, where `sign_convention` changed it |
| `uom` | string | Required alongside any `qty`, never inferred |
| `amount` | number | Standard cost, PO cost or sales price |
| `currency` | ISO 4217 code | Required alongside any `amount` |

Since a unit cannot be guessed, a row that arrives without `uom` is handled conservatively. The skill reading it reports the quantity, refuses to aggregate it and says why. Timestamps get similar treatment. The `as_of` column records when the originating system recorded the row, and if it cannot be resolved to a time zone, the row can be counted but cannot be used for correlating.

## Signs

On `sales_orders` and fulfilment rows, `qty` is positive. When an originating system signs those lines negative, the value is read as its absolute value, the row is flagged `sign_convention`, and the original signed figure is kept in `qty_verbatim`.

## Tabs with their own meaning of quantity

The `production_output` tab carries two quantities, `qty_good` and `qty_scrap`, each paired with `uom`. On the `inventory` tab the quantity is what is on hand at that row's location. A single part held in two places therefore occupies two rows, and those per-location rows are what containment reads.